**Who handles connector review when a customer-managed key is on?**

*Q: First time shipping a Claude connector. Our Console organization uses a customer-managed encryption key, and a coworker says that changes how we request the review for the Claude sign-up dialog. What's the route?*

A: Contact Anthropic support. Your coworker is right: a customer-managed encryption key is one of the data settings that prevent a Claude Console organization from submitting connectors in the Console. Zero data retention and HIPAA readiness are other examples, and the route is the same for them. The feature you want reviewed is sign-up from your connector, part of the Sign in with Claude beta, which displays a **Continue with Claude** dialog box when people add your connector. It stays off for your listing until you ask Anthropic to turn it on.